# Debugging diary: adding reminders to a data-pipeline agent

The agent runs a client-side tool loop on Claude Opus 5.6 through the Claude Messages API. I am adding turn-scoped system messages (`clear_at: "next_user_message"`, beta header `mid-conversation-system-clear-at-2026-08-21`), which the model sees until a later user message arrives.

**09:10.** First 400. My loop sent each tool result as its own user message and put a reminder after each. With two parallel calls, a user message came directly after a reminder. An assistant turn has to sit between them, whether the reminder is rendering or cleared, as with any system message that carries content. Now one user message holds all of a round's results and the reminders follow it.

**09:40.** Our helper puts a cache breakpoint on the last block of the array, which is now the reminder:

```text
messages.3.content.0: cache_control is not permitted on a turn-scoped system message (clear_at: 'next_user_message')
```

A cleared message never enters a cache key, so a breakpoint there could not match. The helper now marks the round's last `tool_result` block. Top-level automatic caching would have skipped the reminder by itself.

**10:15.** Tried retiring a tool in the same message as the reminder, using a `tool_removal` block. The reply was `messages.3: a turn-scoped system message supports text blocks only (clear_at: 'next_user_message')`. Adding `output_config` fails too, with `output_config is not permitted on a turn-scoped system message` and the same suffix. Both went into a separate system message with no `clear_at`. Tool changes are a beta feature of their own.

**11:00.** The reminder stopped reaching the model after round two. A user message containing only `tool_result` blocks clears it, so I append a copy after every results message and leave old copies alone. A server-side tool loop or a `pause_turn` continuation adds no user message, so the reminder would have kept rendering there.